An HR business partner at a restaurant group with locations in Texas and California wonders why his new legal plugin asks about every place the company employs people before it does anything else. The `cold-start-interview` skill of the `employment-legal` plugin, from Anthropic's claude-for-legal repository, gives its own reason. It says employment law is "jurisdictional down to the bone" and that "The right answer in Texas is the wrong answer in California." For that reason the interview maps his footprint, meaning every state and country where the company has employees, and uses it to build an escalation table that knows which rules apply where. His part is to run `/employment-legal:cold-start-interview` and list both states, along with any other state or country that has staff, when the footprint questions come up.